A freelance tester has just joined a client's team and opens a new chat to add a hand-run test for the login page. She has no idea what identifier the client's project carries in the test management system.

She does not have to supply it up front. The testdino-manual-tests skill, from the TestDino plugin in the anthropics/claude-plugins-community GitHub repository, opens its preferred flow with this step: "Call `health` if `projectId` is not known." The step is conditional, so it applies only when the identifier is missing.

According to the plugin's README, a call to `health` should return the user's identity, the connector scope, and the `projectId` values usable in follow-up prompts. She can also ask for it directly with the README's prompt:

```text
Use the TestDino connector. Call health and tell me which projects I have access to.
```